A support manager finds that a troubleshooting tool her team published as a Claude artifact has vanished. When the operations developer checks his report of removals, the same item is listed twice, and he assumes his import has a bug.

The relevant record in the Compliance API feed, `GET /v1/compliance/activities`, is `claude_published_artifact_deleted` (`ClaudePublishedArtifactDeleted`). It records that a published artifact was deleted or unpublished, whether by its creator, by an organization admin, through the Compliance API, or by Anthropic, for example when it was removed for a policy violation.

```
GET /v1/compliance/activities?activity_types[]=claude_published_artifact_deleted
```

The repeat is not necessarily a bug. One artifact can have more than one of these activities, such as when its deletion is retried. To count removed artifacts, he should count distinct `claude_published_artifact_id` values rather than activity records.